**Q: What's the shadow period in the On-Call Kit supposed to catch, and what changes when it ends?**

During shadow, the alert-watch routine posts diagnoses to a review channel rather than the live threads. In the fictional web-shop example in Anthropic's oncall-kit repository, week 1 had 11 alerts, 9 helpful diagnoses and 2 misses. Both misses were webhook-lag cases where the reference file lacked a check humans always ran from muscle memory: queue-consumer restarts. The playbook was amended by PR with one new row in the correlation table, carrying the provenance `seen 2×`. After week 2 (8 alerts, 8 helpful), shadow exited and alert-watch was repointed at the live threads. The team kept paging human for another month by choice.